Setting `SELF_HOSTED_AGENT_PROXY_BLOCK_DANGEROUS_CLOUD_CALLS` and restarting the self-hosted Agent Proxy for Claude Code doesn't prove that dangerous cloud calls are being blocked. The proxy's log gives the answer. One line should show the value you chose, such as `all` or `secrets,credentials`. Without it the blocks aren't active, and the fix is to update the proxy. The line to search for is `agent_proxy_dangerous_cloud_calls_blocked`.